Model support for Agent Skills, the packages of instructions and resources that extend Claude, covers these model IDs, grouped by family.

- Fable: `claude-fable-5-2`, `claude-fable-5-1`, `claude-fable-5`
- Mythos: `claude-mythos-5-2`, `claude-mythos-5-1`, `claude-mythos-5`, `claude-mythos-preview`
- Opus: `claude-opus-5-6`, `claude-opus-5-5`, `claude-opus-5`, `claude-opus-4-8`, `claude-opus-4-7`, `claude-opus-4-6`, `claude-opus-4-5-20251101`
- Sonnet: `claude-sonnet-5-6`, `claude-sonnet-5-5`, `claude-sonnet-5`, `claude-sonnet-4-6`
- Haiku: `claude-haiku-5-5`, `claude-haiku-4-5-20251001`

The list totals twenty models.